**Bringing back a returning customer**

A seasonal tax-form helper lost an accounting firm in May, and the firm wants to return in January. The developer's onboarding code creates a fresh customer record for every sign-up, so he is about to run it again for the firm.

He should skip the creation step. In Claude Platform OAuth Linked billing (beta), the firm already has a user profile (`uprof_…`), the record in his organization that was created to link it. Unlinking didn't delete it, and it now reads **Unlinked** in the Claude Console.

To link the firm again, he sends it to approve the app using that existing profile. No unlink is needed, since the earlier connection has already ended. A second profile would divide the firm's usage history between two records, while reusing the first keeps it together.